`.changelog/version` is the file a maintainer adds to set the next release's version where PRs add changelog entries, per the anthropic-sdk-typescript `CLAUDE.md`. It holds one line, a version higher than the current one, such as:

```
2.0.0
```

Release automation writes the version itself, so it is never edited by hand. If `.version-manifest.json` doesn't exist, automation writes `CHANGELOG.md` and the version files from commit subjects, and a manual edit is overwritten or conflicts with the release PR.